If a proposed worktree directory sits above your main checkout in the folder tree, as a home directory can, Claude Code refuses to use it as an isolated checkout. That directory must be kept, not deleted; what needs fixing is the path. Pick a location that doesn't enclose the main checkout, for example by editing what the `WorktreeCreate` hook (custom worktree creation logic) returns or by giving the `EnterWorktree` tool a different target. The refusal for this case reads `it contains the protected checkout`.